**Two data paths for Claude Code in the terminal under console settings**

A developer's terminal running Claude Code under the Enterprise Admin Console talks to different parties for different purposes. Signing in and fetching the organization's settings involve an exchange of data with Anthropic. Model requests, along with their content, take another route: they leave the terminal for the organization's provider or gateway, or for the provider's base URL when the admin has entered one. This routing holds for as long as the terminal uses the organization's connection, which the admin configures on the console's **Connection** page.